**Getting past a login page without showing Claude the password**

A browser task that reaches a sign-in screen doesn't have to halt there. On a Mac, Claude in Chrome can ask a password manager for the login, and the user confirms every such request biometrically. The manager enters the credential itself, keeping both passwords and one-time codes out of Claude's view. The integration is 1Password for Claude, and it is a beta feature on macOS.